Holding one result from a bulk run of care instructions, a fabric shop's developer can't see how to reach either the reply or the reason for a failure. He has started writing casts and null checks by trial and error.

The Anthropic C# SDK supplies `TryPick` methods for Message Batches results. Each one is used as an `if` condition and fills an `out` variable when the result is of that kind:

```csharp
if (item.Result.TryPickSucceeded(out var ok))
{
    var response = ok.Message;
}
else if (item.Result.TryPickErrored(out var failed))
{
    Console.WriteLine($"{item.CustomID}: {failed.Error.Error.Type.Raw()}");
}
```

In this code, `item` is one entry from `client.Messages.Batches.ResultsStreaming(batch.ID)`. With `TryPickSucceeded`, the variable `ok` has a `Message` property, which is the response. With `TryPickErrored`, the error type comes from `failed.Error.Error.Type.Raw()`, where `Error` appears twice in the path. `item.Result` also has `TryPickCanceled` and `TryPickExpired` for requests that were canceled or expired.